**Google's retention and sharing settings: the risk of leaving one on**

Google's data retention setting and data sharing setting affect where a project's Claude requests can be kept. If either is on for Claude models in a Google Cloud project linked for Enterprise Frontier Safeguards (EFS, beta), Anthropic can retain that project's requests outside the platform's bucket. Both must therefore be off in every linked project. New projects already meet the requirement, as both settings start off. A platform that uses the Cyber Verification Program should ask its Anthropic account team before changing either setting.